**Q: We run a computer use agent on both Amazon Bedrock and the Claude API. Which deployment needs work before Claude Fable 5.2?**

The Claude API one does, if it declares `computer_20251124`. On Claude Fable 5.2, a `tools` entry of that type returns a 400 error on every platform other than Amazon Bedrock. Claude Fable 5 accepts the same entry with its beta header, so an agent that works there can fail after the model switch.

The replacement is the computer use toolset, `computer_toolset_20260801`. Declare it in place of `computer_20251124`, and update your agent loop for the toolset too, since changing the declaration is only part of the migration. Your Amazon Bedrock deployment is the exception and doesn't get the 400 error for `computer_20251124`.